**Q: When is it safe to start adding cloud resources for Enterprise Frontier Safeguards on Claude Platform?**

Start once the Claude Console says that you have access. After you accept the Enterprise Frontier Safeguards (EFS, in beta) terms in the Verification Portal, open the Console's **Programs** page at platform.claude.com/settings/programs and look for **Configure**. Its presence means that access is granted, and adding cloud resources is the next step for a company that uses EFS. A company that accepted the terms only for Enterprise Data Controls doesn't need its own storage bucket. If **Configure** isn't there, check the cases listed at the end of the part of the EFS setup guide titled Accept the terms.